An agent reply that is missing from a client's log right after a brief outage usually points to a gap in the stream. In Claude Managed Agents (beta), the session can emit events while the client is offline, whether an httpx read timeout or a momentary network fault cut the link. Reopening the connection does not bring those events back, because the SSE (Server-Sent Events) endpoint `GET /v1/sessions/{id}/events/stream` has no replay and sends only what happens after reconnection.